Priya, a platform engineer, routes her team's coding sessions through an internal proxy that renames every model. Each morning her terminal greets her with a line she doesn't trust:

```text
⚠ Model "my-gateway-opus" isn't recognized · context assumed to be 1m tokens · ...
```

Claude Code prints this when it can't identify the session's model ID. It then assumes the context window named in the warning (the amount of conversation the model can hold) and auto-compacts the conversation to fit that size. Priya's job is to compare the number in the warning with the model's real window. When they match, she has nothing to fix. When they differ, she gives Claude Code the true size, for instance through a `modelOverrides` entry or `CLAUDE_CODE_MAX_CONTEXT_TOKENS`. After Claude Code recognizes the ID or adopts the window she supplied, new sessions on that ID start without the warning.